**Q: We have a Class II device, so I figure it counts as low risk automatically. Is that what the clinical-trial-protocol skill assumes?**

No. The Section 10.6 guidance in Anthropic's clinical-trial-protocol skill (anthropics/healthcare repository) says a Class II device can be either Significant Risk (SR) or Non-Significant Risk (NSR), so the class alone does not settle it. The guidance describes Class III devices as usually SR and requiring premarket approval (PMA). Class I devices are usually exempt unless they are SR.

If the device is on the 510(k) pathway, the protocol leverages safety data from the predicate device and justifies a similar safety profile. The skill's output is preliminary and does not constitute an FDA or IRB determination.